The Epiq Discover tools for Claude can run what the listing calls "heavy document jobs" on the Epiq Discover eDiscovery platform. Four kinds are named: OCR (optical character recognition), imaging, exports, and near-duplicate detection combined with threading, written in the listing as "near-dupe + threading". As with every call these tools make, such jobs run as the authenticated user.